**Idle means finished, so why did my script quit mid-task?**

*I break out of the Claude Managed Agents stream on `session.status_idle`. Python SDK. It exits while tool calls are unanswered.*

Check the stop reason too. Anthropic's Python reference loop counts a turn as finished only when `session.status_idle` has a `stop_reason.type` other than `requires_action`. It resets that flag on `session.status_running`, `user.message` or `user.define_outcome`, and clears pending calls when the turn finishes and on `session.status_terminated` or `session.deleted`.

```python
match event.type:
    case "session.status_idle":
        done = event.stop_reason.type != "requires_action"
        if done:
            calls.clear()
    case "session.status_running" | "user.message" | "user.define_outcome":
        done = False
    case "session.status_terminated" | "session.deleted":
        calls.clear()
```

Send your `user.message` before starting that loop: it reads the history first and ends at once if the last turn there is over.